The lead agent in Anthropic's Claude Opus 5.5 team runs could start any number of same-model helpers through a tool, but seldom did. With no time-matters sentence or elapsed-time clock, helpers appeared in 5 of 300 attempts on DRACO (deep research), 13 of 1,479 on Humanity's Last Exam, and none of 280 on the physics set. The team figures for the elapsed-time technique therefore mostly reflect the lead by itself, operating under the team's own instructions and tools.